A pottery studio's waitlist tool logs every failed request, and the log is empty. Still, a student's remark "evenings only" never reached her record. The tool sends this schema to Claude Haiku 5.5 with structured outputs, the Claude Platform feature that makes a response follow a JSON schema:

```json
{
  "type": "object",
  "properties": {
    "notes": { "type": "string" },
    "name": { "type": "string" },
    "email": { "type": "string" },
    "age": { "type": "integer" }
  },
  "required": ["name", "email"],
  "additionalProperties": false
}
```

The log is empty because nothing failed. On Claude 5.5 and earlier models, properties are written in schema order, so an output that starts with `name` has passed `notes` and can't include it. The request succeeds anyway:

```json
{
  "name": "Maria Lopez",
  "email": "maria@example.com",
  "age": 29
}
```

Watching for errors won't reveal this loss. The fix is in the schema: list `notes` after the required properties, or require it and allow `null`.